**Q: I'm new to paid ads and worried I'm burning money without knowing where. Can Adspirer show me?**

That is the purpose of its wasted-spend audits. As described in its Claude marketplace listing, the Adspirer agent surfaces four kinds of items that are spending without converting, meaning they cost money but do not produce the action you want, such as a sale or a lead. The four are keywords, ad sets (groups of ads), ASINs (Amazon's product identifiers) and placements (the spots where ads appear). The audits also flag sudden shifts in cost or in conversion rate.